# Blocked, Reconnect, Disconnect, or Remove: choosing a Google Drive control in Claude

Once you have added the Google Drive connector to Claude, you manage it from its own page. Go to your connectors at claude.ai/customize/connectors/yours and select **Google Drive**. The right control depends on what you want to happen.

| Your goal | Select | Where it is |
| - | - | - |
| Turn off one of the connector's tools | **Blocked** | **Tool permissions** |
| Let Claude use a tool without asking | **Always allow** | **Tool permissions** |
| Restore access Claude has lost | **Reconnect** | The connector's row |
| Sign Claude out of Google | **Disconnect** | The page or its three-dot menu |
| Take the connector off your account | **Remove** | The three-dot menu |

**Limiting a single tool.** **Tool permissions** work tool by tool. Tools that make changes start at **Needs approval**. A tool moved to **Always allow** stays usable without a prompt until you set it back to **Needs approval**. Team and Enterprise members may see fewer choices, because an Owner or Primary Owner can limit them.

**Restoring access.** **Reconnect** appears on the row when Claude has lost access to your Google account. Select it and sign in again. For a reconnection error that keeps returning, select **Disconnect** and then connect Google Drive again.

**Signing out versus removing.** **Disconnect** ends Claude's sign-in to Google, and you sign back in later by connecting Google Drive again from the Connectors directory at claude.ai/customize/connectors. **Remove** is the choice when you want the connector off your Claude account.